A network engineer at a logistics firm switched off outside usage tracking in the company's Claude settings, yet the proxy logs still show traffic from the assistant in Excel. She suspects that the switch is broken.

It is working. For Claude for M365 users signed in with a Claude account, the organization setting that turns off third-party analytics stops error reports and most usage events. It does not stop:

* A small set of usage events, which carry no conversation content, file contents, or file names.
* Feature-flag requests, and feature variants sent directly to Anthropic.
* The identifiers on model requests.
* Traces, logs, and metrics sent to Anthropic, other than crash log records.
* Session records sent to Sentry before the add-in has loaded the organization's settings. These count sessions and crashes, can include the user's account ID, and go with the browser's user agent string.